**I thought every Claude model on Google Cloud used an @ sign in its name. Why does a colleague's Claude Opus 4.5 config have a hyphen?**

Your colleague is probably using the other Google Cloud offering. There are two, and they name Claude Opus 4.5 differently. The `@` form belongs to the Google managed one, while the Anthropic managed one puts a hyphen before the date.

| Platform | Claude Opus 4.5 model ID |
| :-- | :-- |
| Claude Models on Google Cloud (Google managed) | `claude-opus-4-5@20251101` |
| Claude Models on Google Cloud (Anthropic managed) | `claude-opus-4-5-20251101` |
| Microsoft Foundry | `claude-opus-4-5` |
| Claude Platform on AWS | `claude-opus-4-5` |

Foundry and Claude Platform on AWS use no date at all. Claude Opus 4.5 is deprecated and retires on January 22, 2027.